A contract dispute over a failed equipment delivery comes down to whether one notice was ever received, and the trial lawyer wants to know where in her preparation the most care belongs. The deposition-prep skill in Anthropic's claude-for-legal litigation-legal plugin calls such a point the pivot fact, the fact the case turns on. The sequence of questions that establishes or undermines it is, in the skill's words, "the most carefully constructed section." Claude is told not to default to one pattern. The question form follows the witness posture identified earlier in Step 1a: tight closed leading questions for an adverse witness, controlled open questions for a friendly one, and a mix for a neutral one. Her questions about the notice would therefore change with who is testifying.